**One API key can hide several harnesses**

Suppose a product serves live chat and also runs a background agent loop, both authenticated with the same Claude API key. The shared key does not make them a single harness, and a fix validated on chat has not been validated on the loop. When migrating for preserved thinking, the check on models such as Claude Opus 5.5 that replayed `thinking` blocks match their conversation, treat these paths as separate traffic classes. Every class gets its own break profile, fixes and validation.